**Browser tools or silence after a project tries to enable Chrome**

After Claude Code reports that a project can't turn on Claude in Chrome, your next step depends on what you want. Needing browser tools immediately means quitting and relaunching:

```bash
claude --chrome
```

For browser tools in future sessions, enable Chrome by default through `/chrome`. Ignoring the message and continuing is also fine. To silence it while staying without browser tools, open the project's `.claude/settings.json` or `.claude/settings.local.json`, whichever holds it, and remove the line for `CLAUDE_CODE_ENABLE_CFC`.